A side chat in Claude Code Desktop, the Code tab of the Claude desktop app, is a place to ask a question without derailing the main thread of a session. A session is a conversation with Claude about your code, and the side chat lets that conversation stay on its task. The Code tab is available with a Pro, Max, Ultra, Team, or Enterprise subscription.